**Meeting minutes: architecture review for a trip-planning agent on Claude Managed Agents (beta)**

*Topic:* Which key encrypts each part of the agent once the Claude Platform workspace has a customer-managed encryption key (CMEK), that is, the team's own key.

**Item 1: Core agent data.** Ines confirmed that the team's key covers agent configurations, environments, webhooks, and sessions together with their events. No action was needed.

**Item 2: Memory.** The agent remembers travel preferences in a memory store (beta). Kofi asked whether pre-release status puts this outside CMEK. It doesn't: memory stores, their memories, and their memory versions are named as encrypted with the customer's key. Dreams (research preview) are named as covered too.

**Item 3: Calendar login.** The agent reaches a calendar service with an OAuth token and a client secret held as vault credentials. Vault credential values are encrypted with Anthropic's key, even under CMEK. They are write-only, so API responses never return them. Ines noted that the request header values of OpenTelemetry destinations follow the same rule: Anthropic's key, write-only, never returned. Kofi will drop the planned admin screen that would have displayed the stored token, because the API won't supply it.

**Item 4: User profiles.** A draft design put free-form traveler notes in the `metadata` field of each Claude Platform user profile. Profile fields such as `name` and `metadata` are encrypted with Anthropic's key, and sensitive personal data shouldn't be stored in profile `metadata`. The group removed the free-form notes from that field.